**Q: I've always enabled every skill with `skills=["*"]` in the Python Agent SDK. That's still the right way, isn't it?**

Not since version 0.2.129 of the Claude Agent SDK for Python. That release made a breaking change under which skill names containing wildcards (`*` or `:*`) in `ClaudeAgentOptions.skills` raise `ValueError` at connect time. Both `skills=["*"]` and `skills=["plugin:*"]` fail.

There are two replacements. One is the string `"all"` in place of the list, which enables every discovered skill:

```python
from claude_agent_sdk import ClaudeAgentOptions

options = ClaudeAgentOptions(skills="all")
```

The other is a `Skill(...)` rule in `allowed_tools`. That rule belongs in `allowed_tools`, not in `skills`, because parentheses in a skill name also raise `ValueError`.